Halfway through a long competitor briefing, after several server tool calls have finished, a sales-prep app gets a refusal. The developer's retry discards the partial text and begins again on another Claude model, which can repeat the tool work and its charges.

Fallback credit, a beta Messages API feature, can keep that progress. Look at `fallback_has_prefill_claim` in the refusal's `stop_details`. If it is `true`, place the refused `content` at the end of `messages` as a single assistant message. First drop tool calls that lack a result, then trim trailing whitespace. Send the retry with the refusal's token in `fallback_credit_token`, and use `fallback-credit-2026-07-01` on both requests.

The fallback model resumes from the partial response, and server tools that already ran are not run again. When such tools have run and the flag is `true`, the token works only on a retry that continues the response.